Code w/ Claude 2026 Tokyo was recorded, and the recordings are available to replay. They cover keynotes, demos, and conversations with the teams behind Claude. The event page for the "Tool, skill, or subagent?" workshop describes this material as "Recorded at Code w/ Claude 2026 Tokyo and ready to replay."